**Enable Claude Tag in this channel** is the switch that turns on Claude Tag, the Claude app for Slack, in one approved channel. It is on the channel's page, which you open from the **Channels** tab under **Claude's access** at `claude.ai/admin-settings/claude-tag`. A channel that isn't listed on the **Channels** tab has to be set up first. Per-channel control is a setting of the Enterprise plan.